**Q: My understanding is that the Zoho Books plugin in the Claude marketplace handles purchase orders fairly fully, with tools to create and update them as well as look them up. Have I got that right?**

Yes. Four purchase order tools appear in the Claude marketplace listing for the Zoho Books plugin: `create_purchase_order`, `update_purchase_order`, `get_purchase_order` and `list_purchase_orders`. Going by their names, they cover making a new purchase order, changing one, fetching one and listing them. Note that the last name is plural while the other three are singular. One action is absent: no tool for deleting a purchase order is listed, although the plugin does list delete tools for some other records, such as `delete_sales_order`.